**I've been looking for the stop reason on `message_stop`, since the name seems to fit, and there's nothing there. Where does a Claude stream put it?**

It arrives on `message_delta`. In a Claude Messages API stream, that event carries message-level updates, including `stop_reason` (why the reply ended) and usage information. The `message_stop` event simply marks the message as complete. In the raw Server-Sent Events format, the two look like this:

```
event: message_delta
data: {"type":"message_delta","delta":{"stop_reason":"end_turn"},"usage":{"output_tokens":12}}

event: message_stop
data: {"type":"message_stop"}
```

Here `stop_reason` sits inside `delta`, and `usage` sits beside it. With the TypeScript SDK you can also await `stream.finalMessage()` and read `stop_reason` and `usage.output_tokens` from the complete message.